Software engineers adding Claude to a production application, whether that application is a chatbot, an automation tool or an AI-powered feature, are the audience for one particular Claude Academy course. It teaches the implementation patterns for that kind of integration work with the Claude API, and its title is "Building with the Claude API". Claude Academy lists it with a notice that it is retiring soon.